**`differ only by letter case or Unicode form` and `Windows can open this path as another file`**

Both of these messages come from `claude plugin validate`, the Claude Code command that checks plugins and marketplaces. They share a cause: the path in question can open a different file depending on the operating system. The message itself says what to alter, so change the name or path as it instructs, then run the validator again.